While testing a cricket match-report generator from the terminal, a developer guesses the address for following one helper agent. She takes the address that works for the whole session, inserts the thread ID in the middle, and gets a 404.

The guessed path doesn't exist in Claude Managed Agents (beta). The suffix `/events/stream` is used only at the session level, and the stream for a single session thread ends in `/threads/{thread_id}/stream`:

```text
Session stream:  GET /v1/sessions/{session_id}/events/stream
Thread stream:   GET /v1/sessions/{session_id}/threads/{thread_id}/stream
No such path:    /threads/{thread_id}/events/stream
```

If the corrected URL still returns 404, an ID may be wrong, or the request may carry no managed-agents beta header. The header value is `managed-agents-2026-04-01`, and without it the beta-gated thread endpoints don't exist. When adding `event_deltas[]` for live previews in a shell, quote the URL or write the brackets as `%5B%5D`.